**Worked example: a payments team handles its first alert**

Suppose a payments team on a Claude Enterprise account has created a Project in Claude Security, the beta feature in Claude.ai that scans repositories for vulnerabilities and suggests patches. The Project contains the team's backend and its client app. Priya set it up, Marcus and Lena write the code, and Tom, an engineering director, wants to follow progress.

Priya opens the Project and clicks **Share**, where each member receives one of three roles: Full, Triage, or View. Marcus and Lena get Triage, because their work is to view findings, update their status, and start fixes. Tom gets View, the role meant for someone who just needs to stay informed.

The team does not want to depend on somebody remembering to open the Claude Security dashboard. Priya therefore creates a webhook and wires it into Slack. Jira would have served the same purpose, since webhooks can feed tools like either one.

Some time after the baseline scan, Claude checks new commits and reports a vulnerability. The new-finding event reaches Slack, Lena sees it there, and triage starts from that message.

Lena works in Claude Code, so she uses the Claude Security connector. She pulls up the finding in her session, fixes the vulnerable code, and resolves the finding before the session ends. The connector supports the same sequence in Claude. If Claude later finds the issue again, a finding marked fixed reopens automatically.